Hassan maintains an inventory MCP server for a hardware wholesaler, and his manager asks what Anthropic would be allowed to do with it once it is sent in for listing. He had guessed that Anthropic would just post a name and a link. The Anthropic Software Directory Terms give three authorizations at submission. First, Anthropic may review and test the software in accordance with the terms. Second, it may collect functional metadata about the software and use it to improve the Anthropic Services. Third, it may share that functional metadata with Anthropic's users. These permissions apply to anything submitted to an Anthropic directory, repository, surface, or similar offering, whether an MCP server, Skill folder, plugin, app, or other software, container, or data. Hassan can report all three to his manager before the wholesaler decides to submit.